Deep in a monorepo, Tomasz starts Claude Code at the repository root, and an hour later the work has moved into a package folder. He keeps losing track of where the session began and where it is now.

Claude Code's status line, a bottom bar that displays the output of a script you configure, can show both places. The JSON sent to the script on stdin has `workspace.project_dir`, the directory where Claude Code was launched, and `workspace.current_dir`, the current working directory. The two can differ when the working directory changes during a session.

A top-level `cwd` field also exists and holds the same value as `workspace.current_dir`. The `workspace.current_dir` form is preferred because it is consistent with `workspace.project_dir`.

```python
import json, sys
ws = json.load(sys.stdin)["workspace"]
if ws["current_dir"] == ws["project_dir"]:
    print(ws["current_dir"])
else:
    print(f'{ws["project_dir"]} -> {ws["current_dir"]}')
```